**Decoding three proxy messages from a traveling laptop**

A sales engineer moves between the office, hotels and home, and her sessions in Claude Desktop on 3P (third-party inference) behave differently in each place. Kwame, on the network team, opens `main.log` from the app's logs directory and finds three kinds of lines:

| Text in `main.log` | Meaning |
|---|---|
| `Keeping system proxy` | The last proxy was reused because the OS answer was direct, SOCKS, or missing. |
| `handing out no proxy` (within a line) | No proxy was handed to a local Code session. |
| `Skipping SOCKS proxy entry` | The OS answered with a SOCKS proxy. |

The "OS answer" is what the operating system replies when the app asks which proxy applies to the inference endpoint. `Keeping system proxy` explains why her new sessions at home still try the office proxy. Quitting and reopening Claude Desktop clears the remembered proxy.